Mei supports a recipe-research agent built on the Claude API, and a colleague asks whether it really consulted its saved notes during yesterday's run. She has the full message history but no separate log.

The history already holds the answer. Calls to Claude's memory tool, which keeps notes in a persistent `/memories` directory, appear in assistant messages as `tool_use` blocks whose `name` is `"memory"`. Each block's `input` holds a `command`, such as `view`, `create` or `str_replace`, and a `path`, such as `/memories`. Filtering on those blocks lists the commands and paths the agent used. In this Python code, `messages` is the conversation as a list of dictionaries:

```python
for msg in messages:
    if msg["role"] == "assistant" and isinstance(msg["content"], list):
        for block in msg["content"]:
            if block.get("type") == "tool_use" and block.get("name") == "memory":
                inp = block.get("input", {})
                print(f"\n[memory {inp.get('command', '?')}] {inp.get('path', '')}")
```

A line such as `[memory view] /memories` shows that the agent checked its directory.